**Worked example: intake for a payment demand**

Consider a hypothetical in-house lawyer whose company is owed money by a vendor. She runs the demand-intake skill from the litigation-legal plugin in Anthropic's claude-for-legal repository, which gathers context before a demand letter is drafted.

*Response window.* The skill notes that 14 days is common for payment demands (against 30 for cure and 7 for cease-and-desist), though the contract or protocol may set the period. Her contract sets none, so she chooses 14 days.

*Parties.* Her company has several entities, so she names the one that is sending. She gives the recipient's name, entity and address, says that its in-house legal team will actually read the letter, and picks `vendor` as the relationship.

*Desired outcome.* Her first answer is "resolution", which the skill treats as too vague. It wants asks such as payment of $X by date Y, cessation of a specific activity, cure within N days or return of specific property. She makes payment by a stated date her primary ask and return of specific property the fallback.

*Deadlines and outreach.* She identifies the external deadline driving the demand. The compliance deadline is the 14 days she already chose. She then describes an earlier informal request, the vendor's response and why she is escalating now.

*Distribution.* She states the delivery method and lists who receives copies.

A slug (folder name) is then generated from the title, counterparty and year-month, and the answers are saved to `~/.claude/plugins/config/claude-for-legal/litigation-legal/demand-letters/[slug]/intake.md`. Her next command is `/litigation-legal:demand-draft [slug]`.